No GitHub token has to be placed in a Claude Code self-hosted runner image for `gh api` calls that travel through Anthropic-managed git, because Anthropic adds the GitHub credential on its end. An operator who wants the `--jq` option to function does need to install `jq` in that image. Both points describe the built-in `gh`, which Claude Code v2.1.287 or later can provide when the image has no GitHub CLI. They apply to self-hosted environments, a public beta for Team and Enterprise plans.